`server_tools.web_search.supported` in the Claude Models API is `true` when a model accepts at least one version of the web search tool, which may not be every version. A request can fail anyway if an administrator has disabled web search for the organization. One level up, `server_tools.supported` is `true` when the model takes web search, code execution or both. Other server tools, web fetch among them, fall outside what `server_tools` reports.